**Q: Aren't `created_by_user_id` and `principal_ids[]` the same filter? Both seem to find "a person's keys" in the Claude API.**

They answer different questions. On List API Keys (`GET /v1/organizations/api_keys`, in the beta organization part of the Claude API reference), `created_by_user_id` matches on the ID of the User who created the key. The `principal_ids[]` filter matches on the user or service account that the key acts as.

Their shapes differ as well. `created_by_user_id` is a single string holding a User ID. `principal_ids[]` is an array of strings that can hold user or service account IDs, and an empty value matches keys acting as neither.

Pick `created_by_user_id` when you want to know which keys someone made. Pick `principal_ids[]` when you want to know which keys act as a given identity.